**I just added the recording scopes in my Zoom app's settings, yet `download_url` still gives 403 and transcripts say `Invalid access token, does not contain scopes`. Do I need a new token?**

Yes. According to the phone reference in the Zoom plugin for Claude, when a Zoom Phone recording `download_url` returns 401 or 403, or recordings or transcripts return `Invalid access token, does not contain scopes`, you should generate a fresh token from the app that owns the needed scopes. After any scope change, re-authorize. Then check the set of scopes on the token itself, since the reference warns against verifying only the app configuration.